At the end of each season, a theater company's ticketing assistant retires its Claude Managed Agents resources in two stages: archive first, delete a month later. The automation was interrupted and rerun, and it now waits forever for a confirmation of the second archive call.

That confirmation will not come. Archiving an environment fires the `environment.archived` webhook, and archiving a memory store fires `memory_store.archived`, but repeating the action on a resource that is already archived emits nothing. The rerun should fetch the resource to read its current state and move on.

The second stage does report in. Deleting an environment or memory store fires `environment.deleted` or `memory_store.deleted` even when it was archived beforehand. After deletion no object is left to fetch, so the handler takes that event as final.